Staff at a car-rental company click the corners of every blank on each new paper form so an app knows where to print answers. The developer would like software to find the blanks and hand back something code can read. Claude can do this through the Claude API: it locates and labels image regions such as form fields, tables, chart elements and UI components, returning bounding boxes or points. OCR pipelines, form extraction, chart parsing and UI element location all rely on this ability.

For JSON instead of sentences, define a schema with structured outputs, the feature that shapes Claude's reply to a schema. An object holding one `[x1, y1, x2, y2]` array per detected element suits the job:

```json
{"return_date": [120, 340, 410, 372]}
```

The prompt should ask for pixel coordinates. The values refer to the image after any resizing by Claude, so pre-resize or rescale.